**When is one long agent loop the wrong shape?**

*I'm new to Claude Managed Agents. My agent researches ten companies one after another and then writes a summary. Is there a sign that I should structure this differently?*

Your task has exactly that sign. In Claude Managed Agents (beta), choose a multiagent session, where a coordinator agent delegates to other agents, over a long single-threaded loop in two situations:

- The work divides into independent pieces: several sources to research, many files or records to process, or anything shaped like "look into N things, then summarize".
- A single piece involves so much reading that it would fill the agent's context.

Ten separate companies followed by a summary matches the first case, so each company can be a delegated piece.